**Reference: which eval files go into Git after `/claude-api build-eval`**

An eval built with `/claude-api build-eval` for a Claude-powered application leaves files in several places. The table shows how the recommended option, "Commit the eval", treats each of them. `<flow>` stands for the name of the flow being evaluated.

| Item | Treatment |
|---|---|
| Runner (runs the app on each input) | Committed |
| Inputs | Committed |
| Grader | Committed |
| `.claude/hillclimb/<flow>/`, apart from `traces/` | Committed |
| `**/traces/` (transcripts) | Listed in `.gitignore` |
| `report.html` | Listed in `.gitignore` |
| `state.json` | Listed in `.gitignore` |
| `trajectory/` | Listed in `.gitignore` |
| `build-report-lite.mjs` | Ships with the claude-api skill, outside the repo |

**The ignored entries.** These four patterns keep derived and bulk output out of version control.

**Transcripts.** A separate option commits `traces/` along with everything else. It pays off in one situation only: the transcripts are themselves evidence that the user wants stored in the repo.

**The report.** Since `report.html` is ignored, a teammate builds a copy locally. Any `/claude-api` command extracts `shared/evals/report/build-report-lite.mjs` with the skill's guides, and the teammate then runs it:

```bash
node "<base directory>/shared/evals/report/build-report-lite.mjs" .claude/hillclimb/<flow>/
```

Here `<base directory>` is the "Base directory for this skill" displayed when the skill loads.